**`terminal host process died — press Enter to restart`**

This is a background session error in Claude Code. It reports that the terminal host process belonging to the session has died, and its second half states the recovery: pressing Enter restarts it. Claude Code also has another wording for the same failure, `This session's terminal host process died`. The instruction to press Enter is part of the first form.